A freelance translator keeps his Claude profile private and assumes that whatever he puts on it stays hidden too. He is about to add a half-finished glossary quiz, an artifact he made in Claude, just to keep it somewhere tidy.

That assumption is wrong. Adding an artifact to a Claude profile (in beta, with adding available on Ultra plans) makes the artifact public, even when the profile itself is private. Other people can open the quiz, make their own copy, and add that copy to their own profiles. A copy may say it's based on his. Those copies may remain after he removes the quiz or makes his profile private. If he isn't ready for strangers to open and copy it, he should leave it off the profile until he is.